An infrastructure engineer ships a small executable named `deploy-tool` with his Claude Code plugin. So far he has told each user to edit their shell profile so that Claude can find the program.

The plugin's `bin/` directory makes that step unnecessary. Files placed in `bin/` under the plugin root are on the Bash tool's `PATH` while the plugin is enabled, so Claude runs them as bare commands. With the file at `bin/deploy-tool`, Claude can call `deploy-tool` by name.

He should check his audience first. claude.ai and Cowork don't install a plugin that has a `bin/` directory, and that includes a plugin distributed through claude.ai organization settings. If colleagues need this plugin on claude.ai or in Cowork, it can't contain that directory.